**Writing descriptions the server can judge from**

State what your custom tool changes when you write its description for Claude Managed Agents, which is in beta. The reason is that server-side evaluation of a custom tool's calls depends on the tool's name and description. A tool named `add_ticket_note`, for instance, can say that it adds an internal note to one support ticket. This evaluation is the `auto` policy, and you select it in the tool's own definition through `permission_policy`.